A craft brewery's developer has finished the MCP gateway that guards the keg-order tools. She wants to try it from the server machine without starting an agent session. Her self-hosted Claude Managed Agents server includes a command that sends a gateway valid and invalid agent tokens, the signed JWTs that name an agent:

```bash
./cma-server check-gateway -config check-gateway.yaml -agent agent_011CYm1BLqPXpQRk5khsSXrs \
  -url https://mcp-gateway.example.com/tickets
```

Each of the three arguments has one job:

* `-config` names a settings file made for this command, separate from the server's own.
* `-agent` is the ID of an agent that the gateway allows, so she substitutes her ordering agent's ID.
* `-url` is the address being tested, which she swaps for the keg-order URL.

If root owns the signing key on that machine, she runs the command with `sudo`.